Two partners at an esports match-recap startup disagree about why condensing chat history earlier saved so much on Claude Haiku 5.5. One credits smaller prompts; the other suspects a pricing tier.

Anthropic's October 21, 2026 test of compaction at a token threshold, the Messages API feature that summarizes history at a trigger, separates the two effects. From the request after the first compaction through the last compaction, triggers of 150,000 (the default), 90,000 and 50,000 tokens cost $0.00605, $0.00181 and $0.00166 USD per request. Repriced with every prompt at the rates for prompts up to 100,000 tokens, the default would cost $0.00206 USD, and 90,000 would save just 12%. Most of the gain came from avoiding Claude Haiku 5.5's long context prices. The test used filler text, no tools and the 5-minute cache, with costs at list prices.